**PHP exception classes for Claude API statuses, by name**

`AuthenticationException` is the Claude API PHP SDK's class for a 401. Like the other status classes, it lives in `Anthropic\Core\Exceptions`:

| Class | Status |
| --- | --- |
| `BadRequestException` | 400 |
| `PermissionDeniedException` | 403 |
| `NotFoundException` | 404 |
| `ConflictException` | 409 |
| `ContentTooLargeException` | 413 |
| `UnprocessableEntityException` | 422 |
| `RateLimitException` | 429 |
| `GatewayTimeoutException` | 504 |
| `OverloadedException` | 529 |
| `InternalServerException` | every 5xx |

Each error code, which names one specific cause, gets a class too. `Anthropic\EnforcedSpendLimitReachedException` is one, and it's outside that namespace.